# Error log digest: five rejections from one staging run

A staging run of our agent on the Claude Messages API logged five 400 errors. The agent uses async tools: a call answered with `status: "running"` (a running result) can take further results later (late results). Each entry gives the message, the finding and the repair.

**1. `` `status` and `is_error` cannot be sent together ``**
Our code never wrote `is_error`. An SDK helper set it, and our code then added `status`. We now assemble the `tool_result` block ourselves and don't use the helper.

**2. ``content cannot be empty if `is_error` is true``**
The block had `status: "failed"` and no `content`. The rule covers that status just as it covers `is_error: true`. The block now names the step that failed.

**3. `each tool_use must have a single result`**
The agent skipped storing an empty Claude response, which left two results of one async call next to each other. Leaving out a response that `max_tokens` cut off can do the same.

**4. `cannot be mixed with other content`**
A final result had a line of text next to its `tool_reference` blocks. An image or a document would fail too. In a running or late result, the message would have been ``a `tool_result` that holds a `tool_reference` block``. Tools that can return such blocks now finish first and get a single final result with nothing beside those blocks.

**5. ``unexpected `tool_use_id` found in `tool_result` blocks``**
The ID was correct, and a message thread contained the call. The continue request's first message started with text. Moving the late result ahead of the text fixed it.